Champions, in Claude Academy's guidance for admins, are people recruited in each department to support a Claude rollout. Their role is to model real workflows and to drive adoption from inside the team they belong to. The recommendation appears as "Identify and enable champions" on the "Set up and govern Claude" page, which links admins to material for building a champion program.